**Q: I want to lock a setting across our Claude for Government tenant for a while, but several organizations have already customized it. Does locking delete their values? I'd hate to make everyone re-enter things afterwards.**

Their values aren't lost. A lock, which you set by expanding a setting on the Config page, choosing **Must use this value** and saving, stops lower levels from changing that setting. While the lock is in place, Claude for Government ignores any value that a lower level had previously set.

If you later remove the lock, those earlier values come back into effect, so nobody has to re-enter them. Plan for that return: unlocking means an organization's old value starts applying to its members again.